Hannah administers tools for a marketing agency. In a new project channel, Claude says that the connection to the agency's reporting API isn't available, yet her server's rules don't single out individual Claude agents, so she has no list to update.

For Claude Tag's federated agent access, this case calls for different checks from adding an agent's subject (its token identifier) to a rule. They apply when the reason says that no identity token was issued, when it says that the connection isn't available in this channel, or when the rule doesn't list exact subjects.

Hannah first confirms that the connection applies to the new channel. She also looks at whether the channel has guests or is shared, since connections can fail in a channel with guests or a Slack Connect channel. If the connection applies and Claude still gets a 401 or 403, she checks whether Claude's requests arrive with no token.